A one-line request such as "write the summary as bullet points" looks like a small addition to the Claude API's server-side summarizer, but it becomes the entire summarization prompt. The default is swapped out, along with its handling of task-critical state, so the custom text has to ask for that state itself. This is how the `instructions` string works in compaction, the edit that summarizes a conversation and continues from there.